File creation in Claude.AI was a recent launch when Anthropic published "Building agents with the Claude Agent SDK" on September 29, 2025. Anthropic said there that the feature relies entirely on code generation: Claude writes Python scripts that produce Excel spreadsheets, PowerPoint presentations and Word documents. The company credited this method with consistent formatting and complex functionality that would be difficult to achieve any other way.